A finance analyst named Mei at a furniture retailer keeps waiting on others to pull numbers out of the company's large analytical database. She asks whether the AI agent in her workspace could run the queries against it directly.

That depends on which data warehouse the retailer uses. The GitHub repository anthropics/claude-tag-plugins, which connects @claude (Claude Tag) to SaaS services, has plugins for three, and all of them run SQL:

- **bigquery** runs SQL, lists datasets and tables, fetches schemas and manages jobs.
- **redshift** runs SQL, polls results, and lists schemas and tables.
- **snowflake** runs SQL statements, polls and fetches results, and covers warehouses.

Each warehouse is its own plugin, so Mei's workspace installs only the one that matches where the data lives. Once it is installed, its skills activate automatically when relevant.